A science librarian is compiling a guide to communities that researchers can join, and for each entry she records when it started and who runs it. She has reached the Model Context Protocol (MCP) group that deals with scientific and engineering workflows.

For the MCP Scientific Computing Interest Group, the initial charter was dated 2026-08-24. It named Cory Kinney as Facilitator, with the term given as Initial and no organization listed. Kinney's GitHub handle is @corykinney, at https://github.com/corykinney. The group type is Interest Group. To round out the entry, she can note that anyone may take part by joining the #scientific-computing-ig channel on the MCP Contributors Discord.